# Troubleshooting: reading the Claude Desktop configuration returns `404`

**Symptom.** You fetch the Claude Desktop Enterprise Admin Console configuration through the Admin API with the command below, and the response status is `404`.

```bash
curl -sS --fail-with-body https://api.anthropic.com/v1/organizations/desktop_config \
  -H "x-api-key: $ANTHROPIC_ADMIN_KEY" \
  -H "anthropic-version: 2023-06-01" \
  -o desktop-config.json.tmp \
  && mv desktop-config.json.tmp desktop-config.json
```

The error message lands in `desktop-config.json.tmp`, and any earlier `desktop-config.json` is left alone. `--fail-with-body` needs curl 7.76 or later; the older `--fail` throws the message away.

**Check 1: did a well-formed key reach the server?** This endpoint answers `404` when the `x-api-key` header is missing or the key in it is malformed. Confirm that `ANTHROPIC_ADMIN_KEY` is set in the shell or pipeline job that runs the command and that it holds the whole key. You can set aside deletion, disabling, and expiry as causes, since those, like an unknown key, give `401`.

**Check 2: which organization issued the key?** A key made in any organization besides your Claude Desktop deployment's also gets `404`. The remedy is a new key: the Primary Owner switches to the deployment's organization at claude.ai and creates one under **Organization settings > API**, with the `read:desktop_config` scope for reading.

**Check 3: has anything been saved?** On a read, `404` can simply mean that no configuration exists yet. Neither the key nor the URL is at fault in that situation. A first write through the API sends `config`, `status`, and `group_settings` with `expected_version` set to `0`, and it requires a key that has `write:desktop_config`.